Garden centers send purchase orders to a plant wholesaler as PDFs: some faint, some upside down, some set in a decorative script, and a few bundled into one enormous seasonal file. The developer forwards everything untouched to Claude and wants a checklist for cleaning up the input.

For PDF support in the Claude API, four preparations give the best results:

1. Use standard fonts, for example in the order template that the wholesaler hands out.
2. Make sure the text is clear and legible.
3. Turn every page upright.
4. Break large PDFs into chunks when needed.

Splitting matters for the seasonal file. A request allows 600 pages, or 100 when its context window is under 1M tokens, and a dense PDF can fill the context window before reaching that limit.